**My deck-refresh plan has a FLAGGED block with numbers I never mentioned. What is that?**

Those are figures that may be derived from the values you are changing but that your old-to-new mapping doesn't include. The deck-refresh skill in Anthropic's pitch-agent plugin has Claude list them to catch second-order effects: if revenue changes, a year-over-year growth rate or market share percentage may now be stale. The skill's illustrative example reads:

```
FLAGGED — possibly derived, not in your mapping:
  Slide 3  — "+15% YoY" (growth rate — stale if base year didn't change?)
  Slide 7  — "12% market share" (was this computed from $485M / market size?)
```

The instruction to Claude for such a figure is "Flag it; don't silently fix it, don't silently leave it."